**Q: I ran the env grep inside a session and saw `CLAUDE_CODE_USE_BEDROCK=1`. So my traffic is definitely hitting Bedrock now, right?**

Not proven yet. In a Claude Code self-hosted environment (cloud sessions executed by a runner on your own infrastructure, in public beta on Team and Enterprise plans), this check only tells you that the provider variable made it into the session:

```bash
env | grep -E 'CLAUDE_CODE_USE_(BEDROCK|VERTEX)'
```

The output describes how the session is configured. It says nothing about where requests actually went. For evidence of the model requests themselves, open the metrics or request logs of the AWS account (for Amazon Bedrock) or the Google Cloud account (for Google Cloud's Agent Platform, formerly Vertex AI) and look for the calls there.